**Q: Our company buys everything through Google Cloud. Can I use the regular Anthropic API from Python, including batches and file uploads, and have the bill come through Google?**

Yes. The Anthropic Python SDK has a client for this called `AnthropicGoogleCloud`, which connects to the offering named "Claude Models on Google Cloud (Anthropic managed)". It gives you the full Anthropic API served through Google Cloud: Messages, Models, Batches, Files, Admin, and every beta surface. Your batch and file workflows are therefore covered.

Two things differ from calling Anthropic directly. You authenticate with Google Cloud IAM credentials, and billing flows through Google Cloud Marketplace. To start, install the Google auth extra with `pip install "anthropic[google_cloud]"` and import the client:

```python
from anthropic import AnthropicGoogleCloud
```